A person who opens an incident thread in Slack may know nothing about the affected service or the outage so far. To serve that person, interim updates, findings, handoffs and write-ups all state four things in short plain sentences: what it is, what users see, since when, and what is being done. This instruction to Claude comes from the claude-tag-oncall plugin in the anthropics/claude-tag-plugins repository, which calls the intended audience a "zero-context reader" and applies the rule always, to every post.